`tool_result` blocks are the only content allowed in the user message that continues a mixed tool turn in the Claude API. A mixed turn is one where Claude called a server tool, which Anthropic runs, together with a client tool, which your code runs, and a `tool_result` block returns the client tool's output. Extra input for Claude, such as a new instruction, belongs in a separate user message sent after the turn completes.